# Environment or App Code? Comparing Four Zoom Probe SDK Problems

Some failures with the Zoom Probe SDK call for inspecting the user's machine and network, and others call for changes in the application. Four entries from "Probe SDK Common Issues", the troubleshooting guide in the Zoom plugin in Anthropic's knowledge-work-plugins repository, show the difference.

## Checks outside the application

When `requestMediaDevices` yields empty sets for mic, camera or speaker, two of the guide's checks concern settings and policy. OS-level privacy settings need to allow the browser to access devices, and browser enterprise policies must not be blocking media device enumeration.

## A mixed case

The network diagnostic sits in between. If `startToDiagnose` runs past the expected duration without a final report, the guide asks whether the `probeDuration` and `connectTimeout` values are reasonable. Its remaining checks look outward: whether the domain and the optional JS/WASM URLs are reachable, and whether a browser or network policy is blocking the probing paths.

## Fixes inside the application

Undefined fields during parsing of the final report are addressed in code. The guide names two pairs of field names that each need a compatibility adapter:

- `basicInfo` vs `basicInfoEntries`
- `supportedFeatures` vs `featureEntries`

Alongside the adapters, it recommends a pinned SDK version, with parser tests aligned to that same version.

Leftover resource use is also resolved through calls the app makes. Its signs are a camera indicator that remains active, or memory or network usage that continues once the user has left the page. The guide lists `stopToDiagnoseVideo` and/or `releaseMediaStream` as calls to make, ties `stopToDiagnose` to an early exit, and ties `cleanup()` to route or page teardown.